A Model Context Protocol proposal has been accepted, and it changes what servers send on the wire. The author assumes the test maintainers will write the tests, the maintainers assume the author will, and nothing happens.

SEP-2484 (created 2026-03-27, Final) names one owner: the sponsor of the SEP, the protocol proposal. The sponsor must ensure that a conformance test gets written for an in-scope Standards Track SEP. The reasoning is that this person already shepherds the SEP through review, tracks the reference implementation and manages status transitions, so the extra duty is a small addition to an existing role.

Ensuring is different from writing. In practice the SEP author is often best positioned to write the TypeScript scenario. Before marking the SEP `Final`, the sponsor confirms that a scenario tagged with the SEP number is merged with a complete traceability file, or that an exemption is documented in the SEP.